**Switching off idle connectors in Claude**

A custom connector gives Claude tools from an unverified remote MCP server, tools that can read data, change it, and take actions for the user. When a connector isn't needed for the work at hand, the recommended precaution is to turn it off. This is done from the conversation itself: click **+** in the chat, find the connector under **Connectors** or **Plugins**, and set its toggle to off. Unless the chat is in a project, the off state carries into new chats until reversed.